The `session` skill in the law-student plugin of Anthropic's claude-for-legal repository is meant for a student who wants to drill a fixed number of questions and have the study plan adapt. Its description lists trigger phrases that signal this intent: "run me 10 questions on [subject]", "do a session on [subject]" and "let's do 5 cards on [subject]". In each phrase, [subject] stands for whatever subject the student names.